Niklas Gustavsson of Spotify was asked by Boris Cherny, in their Office Hours interview, what advice he had for experienced engineers in the middle of the change brought by AI. Gustavsson, the company's Chief Architect and VP of Engineering, told them to focus on the types of problems they are able to solve. He also suggested giving the tools a shot and finding a way to use them that they like. He stressed that the transition is personal and will look different for different people.